**My understanding is that the "AI as an Engineering Leadership Multiplier" webinar doesn't tell leaders to hand their judgment over to AI. Is that right?**

That's right. The webinar, listed on claude.com for Oct 8, 2026, with Sudheer Anne of Stripe, explores practical ways to use AI as a leadership multiplier "without outsourcing judgment, accountability, or the human work of leadership." One of its stated learning goals makes the same point from another angle: applying AI without giving up the parts of leadership that still require human judgment, accountability, trust, and authentic communication. Because the session is part of the Guest Lecture: Leadership in Engineering series, the views expressed in it are the speaker's own, not Anthropic's.